**All the MCP examples I've seen read `file:///` paths. My server's resources aren't files, so am I stuck faking file URIs?**

You don't need to. In the Model Context Protocol (MCP) 2026-07-28 schema, the `uri` parameter of a `resources/read` request, which a client sends to read one resource, is a string that can use any protocol. A value like `file:///project/src/main.rs` is only one possibility, suited to a server that exposes files.

How the URI is interpreted is up to the server. Choose whichever scheme suits your data, put those URIs in the `uri` field of the `Resource` objects you list, and have your server work out what each one refers to when a `resources/read` request arrives.